**Some of our staff already installed extensions in the Claude Desktop app. If I lock that down now, do they keep them?**

They don't. The control is the desktop extension allowlist, found under Organization settings > Connectors > Desktop, which an Owner on a Claude Team or Enterprise plan should turn on if staff use the Claude Desktop app. The order is to switch on the allowlist first and then add the extensions you approve. Anything installed before the allowlist was turned on gets removed, and staff have to reinstall it. Because of that disruption, choose a quiet time to make the change instead of doing it in the middle of a busy working period.